Gareth, a technical writer, notices that Claude has forgotten his house style and the background on his product line since his employer moved Claude Desktop from a cloud provider to Claude Enterprise. He is about to retype it all from notes.

An import page saves him the work. In **Settings > Privacy > Import**, he selects **Add instructions** to bring over personal instructions that his account doesn't have yet. For memory, the organization's memory settings must be in place first. He then selects **Add to memory** on the same page.

The memory step isn't a verbatim copy: Claude saves what's useful to the user's memory, in its own words, so Gareth should expect the wording to differ from before. Both the added instructions and the added memory go to his Claude account.